Prepaid credits or invoiced billing, paid straight to Anthropic: a developer's Claude organization needs one of those arrangements before it can let customers pay for Claude API usage in its product. The product also needs a registered OAuth app, which is the thing that each customer links their organization to. Both conditions apply to Linked billing, a beta feature that is part of Claude Platform OAuth. An organization that doesn't pay Anthropic directly can't offer it.